Anthropic's webinar "Controlling Cost and Maximizing Value: Guidance for Enterprise Admins" teaches a simple operating loop for Claude Enterprise admins. The loop is meant to be run each quarter and has four steps in this order: set defaults, monitor, share results back, adjust. It is taught as part of proving value, alongside the Claude Code Value tab (beta) in the analytics dashboard.